# Decision guide: trial models for summarizing annual reports with charts

A team summarizes annual reports on Claude Opus 5.5 and wants to test alternatives. Four questions narrow the trial.

**Does the baseline handle the material?** Claude Opus 5.5 accepts text and images, so chart images can accompany the report text, and its output is text. Its training data cutoff and its reliable knowledge cutoff (the date through which knowledge is most extensive and reliable) both fall in June 2026.

**Will the reports fit?** Claude Opus 5.5, Fable 5.2, Sonnet 5.6 and Haiku 5.5 each offer 1M tokens of context and 128K of output, so these limits don't separate them. Count on about 555k words, or 2.5M Unicode characters, per 1M tokens with the tokenizer introduced in Claude Opus 4.7. The figure of 750k words describes models before it. For 200k tokens the rough estimate is 150k words.

**Which direction should cost move?** Prices are per million tokens, input then output, against $4 / $20 for Claude Opus 5.5.

- Half the price: Claude Sonnet 5.6 at $2 / $10.
- Lowest: Claude Haiku 5.5, starting from $0.10 / $0.50.
- Double: Claude Fable 5.2 at $8 / $40.

**Is the comparison even?** The effort parameter steers how much a model thinks. On the Claude API it defaults to `high` for Claude Fable 5.2 and to `medium` for Claude Opus 5.6, Sonnet 5.6, Haiku 5.5 and Opus 5.5. Record the effort used in each run. Any model without a default value lacks the parameter.

A test harness can query the limits and capabilities of Claude Opus 5.5 in code through the Models API.